A developer setting up keyless Claude API access for a newsroom's headline-suggestion tool reached the last screen of setup, then waited on a slow deployment. By the time the tool was live, the Claude Console had stopped waiting for it. She wonders whether to start over.

She doesn't need to. The **Connect workload** wizard for Workload Identity Federation first creates the issuer, the service account and the federation rule. Then it listens for 15 minutes for a successful token exchange, the call in which a workload trades its identity provider's JWT for an Anthropic token. Triggering an exchange from the workload inside that window confirms that the setup works.

All three resources persist when the 15 minutes run out. She opens the federation rule's detail page, reruns the test from there, and has the tool trigger an exchange.